**Neither a refresh nor a higher role is the fix**

Refreshing the browser and asking an Owner to step in are common reactions to a blocked save, and neither is the fix for one refusal on claude.ai's Security posture page. Reloading leaves it in place, and it can reach every member able to attest, Owners among them. The right move is to leave the attestation uncleared and get in touch with the Anthropic account team. The refusal in question reads "This control's attestation has a comment that this page no longer shows for your organization."